**Q: What will I be able to do after "Discernment for user experience" on Claude Academy? Deciding whether it's worth the time.**

The lesson, part of the course "AI Fluency for Builders", targets three skills:

1. **Specifying:** applying hierarchy, user flows, accessibility and feedback patterns when you tell AI what to build.
2. **Critiquing:** reviewing AI-generated designs with feedback specific enough to act on.
3. **Making tradeoffs:** deciding intentionally between speed, polish and user needs.

Together these cover the instructions you give before a build, the review you do after it, and the choices about where your effort goes. The lesson is listed at 15 minutes.